**Swapping tools per turn in an agent loop**

*Experienced with other LLM stacks, where I rebuild the tool list each turn and fix typos in old messages as I go. Any latency downside on the Claude API with prompt caching enabled?*

Both habits can cost you. The prompt cache can restart after a change to the model, the tools or a request setting, and after an edit to anything already sent. A restart means the prefix is processed again instead of read from cache, so time to first token goes back up.

Two rules keep latency low. Hold the configuration steady for the length of a conversation, making edits to `system` or `tools` between conversations. And keep history append-only: add new content at the end, and leave earlier messages as they were sent.